**What removing a card from Claude billing does**

Removing a card from Settings > Billing on a web-purchased Claude Pro, Max, or Ultra plan ends its use for upcoming charges. The removed card is not used for future subscription renewals, and it is not used for auto-reload. It is used for those again only if the subscriber adds it back as a payment method.